A data analyst annotated her `~/.claude/settings.json` with a `//` comment to remember why she allowed a command. The next time she started Claude Code interactively, a dialog appeared before she could type anything.

That dialog is a Settings Error. Claude Code raises it when a user, project or local settings file contains invalid JSON or a value that the settings schema rejects. Settings files are strict JSON, so her comment counts as a syntax error, as a trailing comma would.

The dialog, shown at the start of an interactive session, offers three ways forward:

- Repair the file with Claude's help.
- Exit Claude Code.
- Carry on without the broken settings.

If she continues, `/status` shows the affected file and `claude doctor` explains the error. A `claude -p` run never shows this dialog.